**Which ref to put after the `@` in a plugin-scan workflow**

A commit SHA, never `@main`, is what belongs at the end of the `uses:` line when a workflow calls the plugin policy scanner from anthropics/claude-plugins-community. Guidance on this pinning lives in `validate-plugins/RELEASING.md` in the same actions folder. The rule comes from the README of the `scan-plugins` action, whose usage example marks the spot with `<PINNED-SHA>`:

```yaml
uses: anthropics/claude-plugins-community/.github/actions/scan-plugins@<PINNED-SHA>
```